When an investigation in Claude turns to Datadog traces and spans, three listed tools apply. Spans have a search tool, `search_datadog_spans`, and an aggregation tool, `aggregate_spans`, while traces have a get tool, `get_datadog_trace`. This trio is supplied by the Datadog connector, the Claude marketplace integration that lets users analyze and act on Datadog telemetry in natural language.